**Q: What does a keypress tool call from the computer toolset look like in the Claude Messages API? I want to know which fields to parse.**

The object is `ComputerKeyToolUseBlock`, and it has six fields. `type` is `"tool_use"`, `name` is `"key"` and `toolset_name` is `"computer"`. The `id` is a string matching `^[a-zA-Z0-9_-]+$`. `caller` is a `ToolUseCaller`, which says whether the model invoked the call directly or a server tool did so on its behalf. Finally, `input` has the type `ComputerKeyInput` and describes the key or key combination to press.

Here is an example with a placeholder `id`:

```json
{
  "type": "tool_use",
  "id": "example_id",
  "caller": {"type": "direct"},
  "input": {"text": "ctrl+s"},
  "name": "key",
  "toolset_name": "computer"
}
```